Dynamic filtering lets Claude sift web search and web fetch results inside the code execution environment, so the filtering happens before anything enters the context window. The Claude API provisions the needed environment by itself whenever dynamic filtering runs, and a developer doesn't add the code execution tool for it. The current web tools, `web_search_20260209`, `web_fetch_20260209` and later versions, require `code_execution_20260120` or later as their code execution version.